Shortly before a trade show demo, a freelance developer finds that the video meeting inside her Unreal Engine exhibit isn't working. She has a few minutes, not an afternoon, and wants a quick set of checks to run through.

The `zoom-meeting-sdk-unreal` skill includes a file for this. The skill belongs to the partner-built Zoom plugin for Claude in Anthropic's knowledge-work-plugins repository and covers the Zoom Meeting SDK for Unreal Engine. Under its Operations heading it links `RUNBOOK.md`, described as a "5-minute preflight and debugging checklist." That description names two uses: checking an integration beforehand, and working through it once something has failed. She opens `RUNBOOK.md` in the same folder as the skill's `SKILL.md`, at `partner-built/zoom-plugin/skills/meeting-sdk/unreal/`. The skill also lists a separate file, `troubleshooting/common-issues.md`, as the last item in its reading order.